Previewing delta order metrics and subscriptions in a Zoom Commerce order is listed under the write scope, `zoom_commerce:write:order:admin`, the same one that covers creating a subscription order for a Zoom partner. Looking up an order by its order reference ID, or fetching all of a partner's orders, falls under `zoom_commerce:read:order:admin`. This division is stated in the Zoom plugin's granular OAuth scopes reference, `granular-scopes.md`, found in Anthropic's knowledge-work-plugins GitHub repository.